**Deepgram gave me a huge JSON file. Where's the actual text I should hand to Claude?**

It sits a few levels down: under `results`, take the first item of `channels`, then the first item of `alternatives`, and read its `transcript` key. The Claude Cookbook's Deepgram notebook (published April 10, 2024), which transcribes audio and has Claude draft interview questions, wraps that lookup in a small Python helper:

```python
import json

def get_transcript(transcription_file):
    with open(transcription_file) as file:
        data = json.load(file)
        result = data["results"]["channels"][0]["alternatives"][0]["transcript"]
        return result

message_text = get_transcript("transcript.json")
```

`json.load` parses the saved Deepgram output, and the function returns only the plain transcript text, which the notebook then uses as the message for Claude.